At a water utility, Ingrid analyzes meter readings and wants each one shown beside the reading before it and the reading after it. Her teammate needs each customer's earliest and latest account status.

The window function patterns in the `sql-queries` skill of Anthropic's data plugin handle both requests:

```sql
LAG(value, 1) OVER (PARTITION BY entity ORDER BY date_col) as prev_value
LEAD(value, 1) OVER (PARTITION BY entity ORDER BY date_col) as next_value

FIRST_VALUE(status) OVER (PARTITION BY user_id ORDER BY created_at ROWS BETWEEN UNBOUNDED PRECEDING AND UNBOUNDED FOLLOWING)
LAST_VALUE(status) OVER (PARTITION BY user_id ORDER BY created_at ROWS BETWEEN UNBOUNDED PRECEDING AND UNBOUNDED FOLLOWING)
```

`LAG` returns the previous row's value and `LEAD` returns the next row's, both over the same window; for Ingrid, each meter is an entity. The skill writes `FIRST_VALUE` and `LAST_VALUE` with the full frame, `UNBOUNDED PRECEDING` to `UNBOUNDED FOLLOWING`, which spans all of a user's rows.